# Finding out which notification fired and what it said

A script that reacts to Claude Code notifications usually needs the wording and the kind of event. The wording, for example "Claude needs your permission", arrives in `message`. The kind, for example `permission_prompt`, arrives in `notification_type`. A heading may also be present as `title`, but it is optional, so the script shouldn't depend on it. These three fields are what a Notification hook gets beyond the common hook input. Command hooks read the JSON from stdin, and HTTP hooks receive it as the POST request body.